Being signed into Google Docs is a prerequisite when the goal is an automatically drafted product comparison, since the table is written there. The other requirement is identifying the products, which can be done by listing them in the prompt or by leaving their pages open in separate tabs. Clicking from tab to tab is not the user's job. With that setup done, Claude in Chrome, the browser extension for paid Claude plans, navigates among the pages on its own.